**What happens after Word closes in the middle of a task**

A help desk technician is told that Word quit while Claude was working on a long report. He wonders whether something was left behind on the machine that he needs to clear.

Claude for M365 tracks running tool calls in `claude-office-inflight`, an on-device store of crash-detection records with one record for each add-in pane that is running a tool call. Normally the add-in deletes the record as the call ends. If the call never finishes, the record stays for the moment.

The next time a Claude for M365 add-in using the same store opens, a record from a call that began more than 10 minutes earlier usually means that Office or the add-in closed during the call. The add-in then sends a usage event for that record, counts it in a metric, and deletes it, without the technician removing the record by hand.